Requests per minute, input tokens per minute and output tokens per minute aren't separate top-level fields in Claude's Rate Limits API. Each arrives as a small object whose `type` identifies the limiter, for example `requests_per_minute`, and whose `value` is the configured number. A batch group uses the same shape in this sample:

```json
"limits": [{ "type": "enqueued_batch_requests", "value": 500000 }]
```

Every rate limit group keeps these pairs in its `limits` list.